**How to charge a customer with an empty credentials row**

In the database of a fleet-maintenance chatbot, each trucking company has a column for its own Claude credential. The companies that signed up first have nothing usable there, and the developer wonders how their usage can still be charged to them.

Those companies linked through Linked billing, the beta Claude Platform feature in which customers pay for a product's Claude usage through their own Claude organization. They approved only `org:billing_attribution`, a deprecated OAuth scope that gives a customer no token of their own. One route remains for billing them: the back end sends its Claude API requests as the app's operator service account, the identity that the product's back end authenticates as. That route closes when the company's connection ends or when the app turns off operator-only authentication.